**Who runs the tool when you manage the MCP connection yourself?**

Managing your own Model Context Protocol (MCP) client doesn't mean writing the step that executes the tools Claude asks for. The Anthropic SDK's tool runner, `client.beta.messages.tool_runner()` in Python, does that automatically. It needs the MCP tools in Claude API form, and a per-tool conversion supplies them. In this snippet `client` is an `AsyncAnthropic()` object and `mcp_client` is an open, initialized MCP session.

```python
from anthropic.lib.tools.mcp import async_mcp_tool

tools_result = await mcp_client.list_tools()
tools = [async_mcp_tool(tool, mcp_client) for tool in tools_result.tools]
runner = client.beta.messages.tool_runner(
    model="claude-opus-5-6",
    max_tokens=1024,
    messages=[{"role": "user", "content": "List the open tasks."}],
    tools=tools,
)
print(await runner.until_done())
```

The converter is `async_mcp_tool`.